**Glossary: Claude API terms that sound alike or get confused**

**Admin API.** An API for managing an organization's resources from code. Anthropic released it on November 21, 2024. It serves the people who run an organization, while the Messages API serves the application that talks to Claude.

**Canonical model ID.** The model ID that a model alias resolves to. The Models API performs that lookup.

**Citations.** The capability that lets Claude attribute information to the source it came from. It launched in the Claude API on January 23, 2025. Reach for it when a reader needs to know where a statement in an answer originated.

**Custom content document.** One of two document kinds that the Messages API began accepting on January 23, 2025, the day citations launched.

**Models API.** The API for questions about models. It answers three: which models are available, whether a given model ID is valid, and which canonical ID an alias maps to. A beta header stopped being necessary for it on December 17, 2024. It is separate from the Messages API, which is where prompts are sent.

**Plain text document.** The other document kind added to the Messages API on January 23, 2025.

**Prefill.** Text a developer supplies as the beginning of Claude's response. On January 15, 2025, the Claude API started permitting a prefill in requests that use tools. That date describes the API at the time, so confirm prefill support for the model you call.